Holding a Zoom RTMS transcript to English, with no automatic change of language, is arranged in the media handshake. The client sends `msg_type` 3 with `media_type: 8` for transcripts and includes a block selecting text content (5), English (9) and no auto-switching:

```javascript
media_params: {
  transcript: {
    content_type: 5,   // TEXT
    src_language: 9,   // English
    enable_lid: false
  }
}
```

The Zoom Plugin for Claude describes this feature as explicit Language Identification, or LID, control.